**Q: I'm writing a parser for Amazon Redshift Data API results. Timestamps have a `T` in the middle and a zone on the end, and `super` columns are nested JSON objects, correct?**

Neither assumption holds. According to the `redshift-api` skill reference in Anthropic's claude-tag-plugins repository, timestamps come back under `stringValue`, the key used for string cells, in this form:

```
YYYY-MM-DD HH:MM:SS[.ffffff]
```

There is no `T` between the date and the time. A `timestamp` value has no zone, while a `timestamptz` value includes an offset. The semi-structured `super` type is also delivered in `stringValue`, as a JSON string rather than as a nested object.